Logs for a ski-conditions connector show no accounts created from inside Claude, although the developer finished the sign-up code days ago. She has reread her authorization server twice and found no bug.

The cause may lie outside her code. With signing in with Claude, a Beta Service on Claude Platform, connector sign-up starts from a dialog box in Claude that offers **Continue with Claude**. For any listing, that dialog box is off until the developer asks Anthropic to turn it on. Making that request is her next step.

Even afterward, the dialog box won't reach everyone. Members of Claude Enterprise organizations never see it, for example, and neither do people on the Claude mobile apps. Skiers who add the connector from a Claude mobile app will therefore not get the offer.